Lotte Homeshopping deployed an AI assistant to provide 24/7 support for its partner suppliers, according to Anthropic's article on retail AI transformation. The assistant performs three kinds of work: it handles QA (quality assurance) inquiries, it validates documentation, and it guides partners through regulatory requirements. Anthropic lists the deployment alongside those of Shopify and L'Oréal.